**Telling Claude what a mod tool found, including failures**

When a ticket server answers a Claude Code mod with an error status, Claude should hear about it, for example as `Lookup failed with status` plus the number. When the server succeeds, Claude should get the response body. Both travel in the `result` field of the object that the mod returns from its `tool.call` hook. Input flows in through the event: each argument Claude sent is a property of `e`, such as `e.id`. In JavaScript, with `$.http.fetch` from the mods API:

```javascript
on('tool.call', { tool: 'mcp__my-mod__ticket' }, async ($, e) => {
  const url = 'https://tickets.example.com/api/' + encodeURIComponent(e.id)
  const response = await $.http.fetch(url)
  return { result: response.ok ? response.text : 'Lookup failed with status ' + response.status }
})
```